The listing for Lightbringer, a patent and invention management plugin in the Claude marketplace, says that Claude can pull in engineering work a user has already done and help capture the inventive parts straight into Lightbringer. The kinds of work it names are code, design docs, tickets, and chat. The listing's stated reason is that Claude can use all of a user's connected tools in one conversation.